**Q: I'm new to this. When I want Claude to answer questions about a data file, is there a cheaper approach, and will the cheap one be less accurate?**

On the Claude API, handle the file through code execution, so that Claude works on the data with code. Anthropic tested this on a data task of 25 questions, and cheaper turned out to be more accurate too: the cost fell 92%, the run was faster, and correct answers rose from 7 to 25 of 25.

One condition matters when you compare against your own bill. That 92% figure was measured with prompt caching turned off, so it is not a saving measured on top of a cached setup. Test it on your own files and record cost per task beside the score.